**Refactoring bot and contract-review chat: does caching help either?**

*One edits code in a loop with tools. The other has users discussing an uploaded file for dozens of turns. Python SDK.*

Both fit Claude prompt caching. Agentic tool use, with multiple tool calls and iterative code changes, typically needs a new API call per step, and caching enhances performance there. Extended conversations get lower cost and latency, especially with long instructions or uploaded documents. For the chat, start with automatic caching, a single top-level field:

```python
client = anthropic.Anthropic()

response = client.messages.create(
    model="claude-opus-5-6",
    max_tokens=1024,
    cache_control={"type": "ephemeral"},
    system="You help users review the contract they uploaded.",
    messages=[{"role": "user", "content": "Summarize the termination clause."}],
)
```

The breakpoint moves forward as the history grows. A real prompt must reach the minimum cacheable token count for your model and platform.